**Which headers can accompany a request to archive a session?**

When building a request that archives a Claude Managed Agents session (a beta feature of the Claude API), a developer has three listed headers to consider, all optional. Two of them hold plain strings: `anthropic-workspace-id` and `anthropic-version`. The third holds an array of `AnthropicBeta` values and is named `anthropic-beta`. These are the header parameters defined for `POST /v1/sessions/{session_id}/archive`, the Archive Session endpoint.